**Three routes to a set-up Slack channel**

Claude Tag comes to hold a settings record for a channel in one of three ways. Someone can do the setup in claude.ai. Claude can be used in the channel for the first time, typically because a person added it in Slack. A program can send Slack's own workspace ID and channel ID, neither of which is optional, to the beta Claude Tag API that Claude Enterprise organizations use. The endpoint for that third route is Set Up Slack Channel.